**Code review: a Python script that reports Claude model retirement dates**

The submitted script calls the Claude API's List Models endpoint with the `requests` library, where `headers` holds the version and authorization headers:

```python
r = requests.get("https://api.anthropic.com/v1/models", headers=headers)
if r.status_code == 400:
    raise RuntimeError("bad request")
for m in r.json()["data"]:
    print(m["id"], m["retires_at"][:10])
```

**It reads one page only.** The response's `has_more` boolean says whether more results remain in the requested direction. While it is true, send `last_id`, the ID of the last item in `data`, as `after_id` on the next request.

**It fails on null dates.** `retires_at` is an RFC 3339 datetime string when a retirement is scheduled, but it is `null` for an `active` model and for any model with no retirement scheduled. Slicing `None` raises an exception.

**It presents the date as final.** The schedule can be revised until the retirement occurs, so the label should say "currently scheduled", and the output should include `lifecycle`.

**It discards the error code.** This endpoint can answer 400 with `organization_on_hold` or `claude_code_key_creator_not_member`, found at `error.details.error_code` in the body. The general HTTP errors shared by all methods are possible too, so any failing status needs handling.

```python
params = {}
while True:
    r = requests.get("https://api.anthropic.com/v1/models",
                     headers=headers, params=params)
    if r.status_code == 400:
        details = r.json().get("error", {}).get("details") or {}
        raise RuntimeError(details.get("error_code") or r.text)
    r.raise_for_status()
    page = r.json()
    for m in page["data"]:
        print(m["id"], m["lifecycle"],
              "currently scheduled:", m["retires_at"] or "none")
    if not page["has_more"]:
        break
    params = {"after_id": page["last_id"]}
```